**I'm a tenant administrator for Claude for Government, but I can't find the tenant view in the portal. Where is it hiding?**

Look in the footer of the organization admin view for the **Switch to tenant view** link. That link is how tenant administrators reach the tenant view in the Claude for Government portal, which opens in a browser at your agency's Claude for Government address followed by `/gateway`. As for where other people start, organization owners land on the organization admin view, and members with no administrative role land on their account view.